test-command-arguments.sh is an example script in the testing guide of the command-development skill in Anthropic's plugin-dev plugin. It does not run the Claude Code slash command whose name it receives. It prints four test cases (no arguments, a single argument, multiple arguments and special characters), each with an expected result and the line "Manual test required". The second case looks like this:

```bash
echo "Test 2: Single argument"
echo "  Command: /$COMMAND test-value"
echo "  Expected: 'test-value' appears in output"
echo "  Manual test required"
```